**`max_content_tokens` beside `blocked_domains`**

`max_content_tokens` caps how much fetched page content `web_fetch` includes in the context of a Claude Managed Agents agent (beta header `managed-agents-2026-04-01`). It takes a positive integer and can sit on the same entry as `blocked_domains`, the list of hosts that the tool can never reach. This Python tool definition forbids `ads.example.com` and sets the cap to 50,000:

```python
{
    "type": "agent_toolset_20260401",
    "configs": [
        {
            "name": "web_fetch",
            "blocked_domains": ["ads.example.com"],
            "max_content_tokens": 50_000,
        },
    ],
}
```